Interface designer Hannah is coloring a view of code changes and needs added, removed and unchanged lines to be distinguishable at a glance. She would prefer exact values to guesswork.

The diff review template of the playground skill, in the playground plugin of the GitHub repository anthropics/claude-plugins-official, styles four line types. A `context` line has a transparent background, default text and a space prefix. An `addition` gets a `+` prefix, a green tint (#dafbe1 light, rgba(46,160,67,0.15) dark) and green text (#1a7f37 light, #7ee787 dark). A `deletion` gets a `-` prefix, a red tint (#ffebe9 light, rgba(248,81,73,0.15) dark) and red text (#cf222e light, #f85149 dark). The `hunk-header`, which opens a block of changes, has an `@@` prefix, a blue tint (#ddf4ff light) and blue text (#0969da light).

For the hunk header, Hannah will find only light-mode values in the template's styling table.